# How to correct the tags on a finished claude.ai project

Work on a project often ends before its bookkeeping does. In a Claude Enterprise organization, a project tag is a label on a claude.ai project, made of a tag key and a value such as `cost_code` set to `CC-4410`. The Admin API for project tags is in beta (beta header `ce-project-tags-2026-10-09`) for eligible Claude Enterprise organizations. These steps use the Python SDK.

**1. Find out whether the project was archived or deleted.** An archived project's tags stay open to reading and setting, the same as any other project's. A deleted project is gone from these endpoints, and a request for it returns a `404` error.

**2. Get the right ID.** The endpoints accept both kinds of project. A project in the new projects experience has an ID that starts with `chan_`, which appears in its claude.ai URL. A classic project has an ID that starts with `claude_proj_`, which is not the ID in its URL. Get that one from a CSV export in claude.ai, the Analytics API, or the Compliance API. The project must belong to your organization, because another organization's project returns `404`. So does a project protected with trusted devices, among others.

**3. Read the tags, then change them.**

```python
client = anthropic.Anthropic()
project_id = "claude_proj_01KGp4eZNug9ri4kE35RSppq"  # archived

current = client.beta.organization.apps.projects.tags.retrieve(project_id)
print(current.tags)

updated = client.beta.organization.apps.projects.tags.update(
    project_id,
    tags={"cost_code": "CC-4410"},
)
print(updated.tags)
```

The update touches only `cost_code`, and the response holds all of the project's tags after the change.

**4. Don't expect past totals to move.** Usage counts toward the value that the project had when the usage occurred. A corrected tag on an archived project applies in reports only from the time that you set it, so earlier spend keeps its earlier value or stays untagged.